**One package for Claude on several clouds**

A small consultancy writes invoice-reading scripts for clients who reach Claude through different cloud providers. Its developer has started a spreadsheet to track which library each client needs, assuming one library per cloud.

The spreadsheet needs only one package name. The Anthropic Python SDK's base `anthropic` package already contains six platform client classes. The pip extras, written in brackets, supply the additional dependencies that those classes need:

- `AnthropicVertex`, for Claude Models on Google Cloud (Google managed): extra `vertex`
- `AnthropicGoogleCloud` (beta), for Claude Models on Google Cloud (Anthropic managed): extra `google_cloud`
- `AnthropicBedrockMantle` and `AnthropicBedrock`, for Amazon Bedrock: extra `bedrock`
- `AnthropicAWS` (beta), for Claude Platform on AWS: extra `aws`
- `AnthropicFoundry`, for Microsoft Foundry: no extra

For a client on the Google-managed offering, the setup is one install and one import:

```bash
pip install "anthropic[vertex]"
```

```python
from anthropic import AnthropicVertex
```